The exit ticket in the Formative Check section of the `k12-lesson-differentiation` skill's social studies teacher plan, from Anthropic's k12-teacher-skills repository, needs explicit sort criteria stating what a student must produce or demonstrate for that lesson's standard. Generic bucket labels without lesson-specific criteria do not pass. The skill's example defines "Got it" as stating a claim and citing two sources with sourcing reasoning, "Almost there" as a claim with evidence but missing or generic sourcing reasoning, and "Needs re-teaching" as being unable to state a claim independently or citing without attribution.